An analyst at a health plan is asked whether sending members to a food bank changes anything for them, and a count of referrals cannot answer that. Anthropic's case study of Mid-Ohio Food Collective says health plan partners can now see whether a referral became a visit, and whether a visit became a healthier patient. Referrals reach the Food Collective through FreshTrak Health, the platform behind its Mid-Ohio Farmacy program. In a matter of weeks, the team also built a self-sufficiency assessment, a picture of a household's housing, income and health needs beyond the food visit, which case managers record in that same system. The Food Collective looks at those needs because a pantry visit is usually a symptom of something else, such as a lost shift, a medical bill or a rent increase.